**Q: I supervise a law school clinic. What would Anthropic's Claude for Legal give me and my students?**

Look at the `legal-clinic` plugin in the anthropics/claude-for-legal repository. It starts with professor setup and a student semester ramp, and it includes a supervisor guide for each practice area with a pedagogy posture of assist, guide or teach. For casework, it provides structured intake with cross-area issue spotting, deadline tracking with malpractice-aware caution, memo scaffolds, and client letters in both routine and plain-language forms. It also supports semester handoffs. According to the Claude for Legal README, the plugin is built within ABA Formal Op. 512.